# Worked Example: A Team's First Task with Claude Tag

Priya's team runs a product launch from a Slack channel and wants help from Claude Tag, which is Claude working in a Slack workspace. Priya has nothing to install or configure herself, and her admin hasn't restricted who can invoke Claude. Claude works only in channels it has been added to, though, and it isn't in this one yet.

She types `/invite @Claude` in a thread she has open, and Slack rejects it, because `/invite` can't be sent from inside a thread. She runs it again in the channel's message box, and Claude joins. Mentioning `@Claude` in a message would also have worked, since Slack then prompts her to add it.

Claude posts a short intro unprompted, having read the channel's history, and suggests a few tasks it could pick up. It does so because a person invited it for the first time. The intro would not have posted if a bot had added Claude, if the channel were org-shared, or if the channel already had memory.

Priya sends:

```text
@Claude where are we on the launch checklist? Pull what's still open from this channel and #design-review.
```

Claude works in the thread and posts the result there. Everyone in the channel sees the checklist and results, and her teammate Marco replies to steer the work. His requests get the same access as hers, which an admin set for the channel.

Priya skims the status summary. When Marco later asks for a customer announcement, she reads that draft carefully, as anything going to a customer or changing a system deserves. One point needs checking, so she asks Claude to show its work in the same thread.